Nothing in the Claude Managed Agents (beta) API says that a given thread is working in "Read the contracts" or in "Reconcile the findings". To show how far a workflow run, the background execution of the agent's program, has advanced, listen for `workflow_run.phase_started` and `workflow_run.phase_ended`. Take the phase ID from the event and look it up among the `phases` declared when the run was created, allowing for an ID that isn't listed there. In the event, the ID looks like this:

```json
"workflow_run_phase_id": "wrph_01Kd3a1f3"
```